**Q: We build simulation models ourselves, so I'm curious: how does the written evidence in Anthropic's Clinical Trial Forecast skill get laid out for the quantitative model?**

Through a table. The skill, in the GitHub repository anthropics/life-sciences, builds a Monte Carlo simulation in its Model phase. Its integrator prompt, which governs the agent maintaining the synthesis for one report section, says that where a report section feeds a quantitative model, the synthesis should end with a table titled "Quantities for the model". The table lists five things:

- quantity
- best estimate
- plausible range
- basis/citations
- confidence

The requirement is conditional: the prompt asks for this table where the report section feeds a quantitative model.